**The `AgentMessage` event (Managed Agents, Rust)**

`AgentMessage` is the variant of `BetaManagedAgentsStreamSessionEvents` that carries the agent's message in a Claude Managed Agents stream (beta, Rust SDK). Its `content` is a collection of `BetaManagedAgentsAgentMessageContentBlock` values. A block of the `Text` variant exposes its string as `text`, so printing the reply takes a loop over the content and a check of each block's variant.

```rust
use anthropic::types::beta::sessions::events::{
    BetaManagedAgentsAgentMessageContentBlock as Block,
    BetaManagedAgentsStreamSessionEvents as Event,
};

match event {
    Event::AgentMessage(message) => {
        for block in message.content {
            if let Block::Text(block) = block {
                println!("{}", block.text);
            }
        }
    }
    _ => {}
}
```